The Claude Console offers self-serve HIPAA readiness to eligible organizations. An organization admin opens the Data privacy page at `platform.claude.com/data-controls/privacy`, reviews Anthropic's standard business associate agreement (BAA) and executes it there. A user who cannot open that page, or cannot find the option on it, should ask an organization admin to enable HIPAA readiness. An organization that requires a negotiated BAA has to contact the Anthropic sales team instead.